`temperature`, `top_p` and `top_k` all have the same effect when set in a request to Claude Sonnet 5 (`claude-sonnet-5`): the API answers with a 400 error. Any one of the three is enough to cause it, so dropping `temperature` while keeping `top_p` still produces the error. Requests to this model should leave out all of these fields:

```text
temperature
top_p
top_k
```